A developer inherits an expense-approval automation from someone who left the company. No write-up exists, and she has to tell her manager what the workflow does and where it branches.

The "explain" skill of Automation Anywhere Code, a plugin listed in the Claude marketplace, fits this case. It explains an Automation Anywhere Process, along with everything that Process calls, as a full Process Design Document in markdown. A Process is the part of a solution that holds forms, approvals, decisions and AI agent steps, and it calls API Tasks and TaskBots.

According to the plugin's listing, the document is "written from the saved code alone", so the missing write-up is no obstacle. The result covers the process flow and every decision. She uses "explain" on the inherited Process and gets a markdown document describing both the Process and the pieces it calls.